Because the plugin has no tool that deletes a portfolio it saved, an advisor needs to know its name and location to find it later. Claude is therefore instructed to list, without being asked, each thing it really created or renamed in a connected system, one plain line each, for example: "Along the way, in order to generate these materials, I created the Henderson Family — Pre-Meeting 2026-09-25 portfolio for you in [system]." It is a report, not a request, placed just ahead of the closing offers. The rule comes from `/pre-meeting` in Anthropic's Claude for Financial Advisors.